Kwame inherited three integrations from a colleague who changed teams. He wants to know which identity each one's server uses when it talks to Claude.

The creation records in the Claude Compliance API feed help. On the `platform_oauth_app_created` activity, returned by `GET /v1/compliance/activities`, the optional `operator_service_account_id` field holds the tagged ID of the app's operator service account. That is the account the app's back end authenticates as when it calls the Claude API.

One of Kwame's three records has no value there, which has two possible explanations. The field is null or absent when no operator service account was set at the time the app was created. It is also null or absent for an app that uses Apple App Attest. An empty field alone does not tell him which case applies.